The Lawstronaut MCP, the Model Context Protocol server for legal data that the Lawstronaut plugin connects to Claude, includes ten tools whose names begin with `list_`. In the order shown on its Claude marketplace page, they are:

```
list_jurisdictions
list_portals
list_domains
list_subdomains
list_categories
list_subcategories
list_law_types
list_authority_types
list_issuing_authorities
list_documents
```

The server has five further tools besides these ten, for fifteen in total.